PR Test Analyzer, an agent in the PR Review Toolkit plugin on the claude.com marketplace, looks for gaps in test coverage. It also ranks the missing tests, prioritizing them by impact. A request like "Check if the tests cover all edge cases" is an example prompt that activates it.